**Planning a tunnel upgrade**

*Upgrading our Claude Enterprise MCP tunnel next sprint. What info is published per release?*

Versions and digests. Releases of MCP tunnels in Claude Enterprise are listed with both, in Anthropic's "Releases" reference.

That list identifies the releases, while the upgrade procedure is a different topic: the "Migration" guide covers upgrading a release and leaving the research preview.

Count your tunnel clients beforehand, meaning each pod or host that runs the tunnel stack. A tunnel allows 4 at a time, and you should run three at most across all clusters and hosts, because a change can add one. Above 4, a client can connect at first and be refused at a later reconnection.